After a trade event, an office assistant named Kwame has a list of potential clients to add to his employer's FINNY account. Some rows look incomplete, and he doesn't want anything sent in before he has seen what will work.

Uploading prospects is one of the things the FINNY connector for Claude supports, and its marketplace listing describes a check that comes before the upload. According to the listing, Claude previews the list first and shows which rows FINNY can use and which it can't. The listing adds: "Nothing is uploaded until you approve." In practice, Kwame asks Claude to upload the prospects, reads the preview of usable and unusable rows, and then decides whether to approve. The connector's tools include both `preview_prospect_upload` and `upload_prospects`.